**Q: I just uploaded our floor plan to the morning report skill in Claude for Manufacturing. What is it supposed to do with it?**

In the Claude for Manufacturing plugin, a reference implementation in anthropics/claude-plugins-official, the `daily-production-report` skill handles floor plans in Step 9a, its floor view step, under the rules in `reference/floor-schematic.md`. Attaching a plan triggers a setup turn, as does asking for a floor view when no layout is on file. The skill tells Claude to state the count first, propose each match with both spellings verbatim, list what did not match on either side, and ask for a yes per area. Turn 1 only shows the proposal. The save happens in turn 2, and only with a name or role the person typed.